**Q: Do we have to opt in before Claude Desktop copies plugin hooks to SSH hosts? We run on Bedrock.**

No opt-in is needed. Copying plugin hooks to the host in SSH remote sessions is on by default for Claude Desktop deployments on:

- Amazon Bedrock
- Amazon Bedrock Mantle
- Claude Platform on AWS
- Claude Models on Google Cloud (Anthropic managed)
- Google Cloud's Agent Platform
- Microsoft Foundry
- An LLM gateway

The gateway case includes a Claude apps gateway that serves Code sessions no `code` settings, for example because its policies use `cli`. The copying requires Claude Desktop 7.37095.0 or later, with macOS or Linux on both device and host. Copied hooks run as the SSH user, outside the sandbox.